**I'm new to Zoom development and only know about scheduling meetings. What else does the REST API cover?**

The `build-zoom-rest-api-app` skill in the partner-built Zoom plugin for Claude lists these features of the Zoom REST API:

- Meeting management: create, read, update and delete meetings with full scheduling control.
- User provisioning: create, update, deactivate and delete users.
- Webinar operations, including registrant management and panelist control.
- Cloud recordings: list, download and delete them, with file-type filtering.
- Reports and analytics: usage reports, participant data and daily statistics.
- Team Chat: channel management, messaging and chatbot integration.
- Zoom Phone: call management, voicemail and call routing.
- Zoom Rooms: room management, device control and scheduling.
- AI Companion: meeting summaries, transcripts and AI-generated content.